A dozen economists belong to two directory groups at their agency: a small research group and a large group for all staff. They should be in the Research Office organization of Claude for Government, but the tenant administrator added the all-staff rule first, and it sends them to Operations Bureau.

With directory sync (SCIM provisioning) connected, **Provisioning rules** in the tenant view route synced groups to organizations, and the first matching rule wins. Someone who is in both groups is therefore placed by whichever rule comes first.

The working order puts the narrower group first. The administrator adds the rule that routes the research group to Research Office, then the rule that routes the all-staff group to Operations Bureau. The economists match the first rule, and the remaining staff match the second.